**Interpreting the authentication outcome in a Zoom Windows app**

Authentication against the Zoom Meeting SDK on Windows has one listed success value and three listed failure values. A successful attempt is reported as `AUTHRET_SUCCESS`. An empty key or secret is reported as `AUTHRET_KEYORSECRETEMPTY`, an invalid JWT token as `AUTHRET_JWTTOKENWRONG`, and an operation that timed out as `AUTHRET_OVERTIME`. The four are values of `AuthResult`, the authentication result type described in the Zoom plugin's Meeting SDK Windows reference in Anthropic's knowledge-work-plugins repository.